Fatima, an editor, asked Claude Tag in Slack to review the chapters of a staff handbook against the style checklist. The findings covered seven chapters, but she knows there are eight. She can open the eighth in Google Drive without trouble.

Her own access isn't what counts here. Claude Tag works through a connected account, the account that links the tool to Slack, and it can reach only what that account can see in the tool. A file that Fatima can open stays out of Claude's reach if the connected account can't see it.

When a document is missing from a review, the fix is to ask an admin to share it with the connected account. Fatima sends her admin the name of the eighth chapter and asks for exactly that, then requests a review of it.